Leaving a single argument out of the item-handler call is enough to break every session with attached memory stores in a self-hosted Claude Managed Agents environment. Such sessions fail at claim time, because the worker (your process that claims queued work and executes tools) cannot mount the stores without a per-session credential. Each claimed work item brings that credential in its `secret` field. Forward it every time: `work_secret=work.secret` to Python's `handle_item`, `workSecret: work.secret` to TypeScript's `handleItem`, and `WorkSecret: item.Secret` in the options for Go's `worker.HandleItem`.